A genealogy app stores Claude's replies about family records as JSON and copies response bytes to a file in chunks. Its developer has always gone through the underlying HTTP object, writing `r.http_response.json()` and `r.http_response.iter_bytes()`, and asks whether 1.x of the `anthropic` Python SDK forces a rewrite.

It does not: those 0.x forms still work and may stay. For new code there is a shorter route, because the object returned by `.with_raw_response` now exposes `json()` along with the iterators `iter_bytes()`, `iter_text()` and `iter_lines()` directly. On a sync client (`APIResponse`) they are called plainly, as in `r.json()`. On an async client (`AsyncAPIResponse`), `json()` is awaited and the iterators are consumed with `async for`:

```python
data = await r.json()
```

```python
async for chunk in r.iter_bytes():
    ...
```